A customer-support software vendor has an agent that tags new tickets every ten minutes. Around midday, when staff are chatting with agents heavily, the tagging starts late, and several expected runs seem to collapse into one. The vendor runs self-hosted Claude Managed Agents.

Busy servers explain both symptoms. The tagging job is a scheduled deployment, which runs an agent at set times. When every server is busy, a scheduled run waits up to 30 minutes so that people's messages go first, and then it starts. A schedule that comes due several times during the wait runs once.

If busy servers often delay runs, there are two remedies: add a server, or raise `scheduler.max_concurrent_turns`. To see which runs were skipped, the developer can search the server's log for this text:

```
skipped a deployment's scheduled runs
```